**Claude Sonnet 5: introductory price made standard**

Claude Sonnet 5 was first offered at an introductory rate of $2 / $10 USD per MTok (million tokens). On August 10, 2026, that rate was made the model's standard price. A change to $3 / $15 USD per MTok had been scheduled for September 1, 2026, and the same announcement said that the increase would not occur.